**How does a C++ app using the Zoom Video SDK for Windows get told when something happens in a session? I'm new to it and can't find where the events arrive.**

Events arrive through `IZoomVideoSDKDelegate`, the SDK's C++ callback interface. The Windows API reference in the partner-built Zoom plugin of Anthropic's knowledge-work-plugins repository declares every method on it as pure virtual, in the form `virtual void ... = 0`. You write a class that implements those methods and register an instance with `addListener` on `IZoomVideoSDK`, the main interface returned by `CreateZoomVideoSDKObj()`. A matching `removeListener` takes the same pointer type.

```cpp
// On IZoomVideoSDK
virtual void addListener(IZoomVideoSDKDelegate* listener) = 0;
virtual void removeListener(IZoomVideoSDKDelegate* listener) = 0;

// One of the methods on IZoomVideoSDKDelegate
virtual void onSessionJoin() = 0;
```